# Questions and answers: imports and device moves in Claude Desktop on 3P

These answers apply to Claude Desktop on third-party (3P), which uses your organization's own inference provider.

**How do I get my work onto a new device?**
Start on the old device: check what an export moves and export your data. Finish on the new device by importing the data, turning on plugins, skills, and scheduled tasks, and setting up local MCP servers.

**Why does the claude.ai import wizard show "Downloading the program that converts your chats…"?**
You clicked **Import** on a computer without the needed version of the Claude CLI binary, the helper program behind imports and conversations. Claude Desktop 4.23118.0 or later tries to download that version first.

**What does "The import can’t start until a one-time download finishes" mean?**
No version of the binary on this computer can import a claude.ai export, and the download hasn't finished. With a sign-in import, you may see it under **Couldn’t fetch your export**, right after you click **Fetch export**.

**Does that message stop the download?**
No. A running download keeps going, and running the import again retries a failed one. Give it a few minutes, then import again.

**My version is older than 4.23118.0. I sent a message in a new conversation and got a reply, but "Importing a claude.ai export needs a newer version of this app" is still there. What now?**
Ask your administrator to follow the "Workspace or Claude CLI fails to download" troubleshooting steps. The earlier version of the binary should stay in place, because your conversations run on it until the download succeeds.